**Row 10 placeholder in the Compliance API Security posture check: there's no event to copy, so what goes in it, and how does the comparison treat it later?**

Row 10 means the Security posture endpoint shows an `attestation` with no matching Activity Feed activity in your store. Fill the placeholder from the response entry for that control, and mark it as having no activity. When you look up the control in the decision table, read the placeholder as an `attested` activity at that `attested_at`, with the value that pairs with its `status`, if one does. `attested_completed` pairs with `completed`; `attested_accepted_risk` and `failed_check_accepted_risk` pair with `accepted_risk`; nothing pairs with `control_failed`.